The `id` key inside `data`, written `data.id`, is deprecated in Claude Managed Agents webhooks, and handler code should not depend on it. Its replacement is the ID field named after the resource that the event concerns. For a session, that field is `data.session_id`. Because payloads carry only an event type and IDs, the handler passes this value to a retrieval call to get current state. In the Anthropic Python SDK, where `event` is a verified webhook event:

```python
data = event.data
session = client.beta.sessions.retrieve(data.session_id)  # not data.id
```